**Why an archived session is missing from a Bedrock session list**

An archived Managed Agents session does not show up in a plain listing on Amazon Bedrock, because the beta endpoint `GET /anthropic/v1/sessions` excludes archived sessions unless told otherwise. Sending `include_archived=true` in the query string brings them back. In the combined results, archived and non-archived sessions can be told apart by a timestamp: a date-time marks when the session was archived, and null means it is not archived. That timestamp is the `archived_at` field.

```json
{ "id": "sesn_011CZkZAtmR3yMPDzynEDxu7", "archived_at": null }
```